A startup founder sells scheduling software two ways, as a website customers log into and as an installer for customers' own servers, and wants to know which licenses to watch for each. The `oss-review` skill in the ip-legal plugin of Anthropic's claude-for-legal repository gives a separate list per delivery method.

For SaaS, where users reach the software over a network, the skill says the licenses that materially matter are AGPL, which has a network trigger; permissive licenses, whose attribution matters in any UI; and SSPL, BUSL or Elastic if the software is repurposed as a competing service. For a distributed binary, meaning compiled code shipped to users, they are GPL, LGPL, MPL and EPL, all of which trigger on distribution, plus permissive attribution. The founder's on-prem installer falls in the second group, so one dependency list yields two sets of obligations.